A coworker with no Claude account can still tag Claude in the company's Slack workspace and get an answer that draws on the team's connected tools, from Google Drive to BigQuery to GitHub. This is the out-of-the-box behavior of Claude Tag, where anyone in the paired workspace may tag Claude, account or no account. Claude Tag runs on Team and Enterprise plans.